Context-centric decomposition means dividing work between AI agents according to the context each piece needs, not according to the type of work. The definition comes from Anthropic's article "Building multi-agent systems: When and how to use them," dated January 23, 2026. That article calls the choice of how to divide work between agents the most important design decision when adopting a multi-agent architecture. Anthropic says it has observed teams frequently making this choice incorrectly, which produces coordination overhead that negates the benefits of using multiple agents.